Reviewing logs from a hiking-trail conditions bot on Claude Sonnet 5.6 (`claude-sonnet-5-6`), a developer sees content blocks with blank reasoning text. They look like clutter, so the plan is to filter them out before returning the trail lookup's output to Claude.

Those blocks have to stay. During tool use on the Claude API, the `thinking` blocks of the last assistant message must be passed back with the tool result. They appear blank because `display` defaults to `"omitted"` on Claude 4.7 and later models, which leaves each block's `thinking` field empty; an empty block still goes back.

The simple way to comply in Python is to resend the entire `content` array untouched. With `response` as the first reply and `tool_results` as the list of `tool_result` blocks:

```python
messages = [
    {"role": "user", "content": "Is the ridge trail open today?"},
    {"role": "assistant", "content": response.content},
    {"role": "user", "content": tool_results},
]
```

Setting `thinking={"type": "adaptive", "display": "summarized"}` fills the field with a summary.